Claude Managed Agents treats the advisor, a model consulted for strategic guidance, as a property of the agent. No tool definition is written for it. The agent's `multiagent` block carries the setting, which is in beta:

```
"advisor": {"type": "enabled", "model": ...}
```

With that entry in place, the primary thread of a session can consult the named model while a turn is still in progress. The Messages API differs here, because it declares the advisor in a request's `tools`.